Before approving a budget, a strategy director at a retailer in Milan wants to hear how other organizations in her region have put AI systems to work. She has three questions: how they rolled them out, which rules they had to think about, and what results they could measure.

Anthropic and Mesh-AI address these in their on-demand webinar "Building with Claude in Europe: Agent Fundamentals", a technical deep-dive into building production-ready AI agents with Claude. The webinar shares insights from customer deployments across Europe, and its description names three areas that those insights cover. Deployment patterns correspond to her question about rollout, regulatory considerations to her question about rules, and measurable outcomes to her question about results. Because the material draws on real-world deployments by European customers, it concerns the region in which her company operates.